An engineer at a staffing company is writing an offboarding service. It first archives a departing employee's claude.ai chats and then removes them, and the engineer needs to know which credential to request.

For a Claude Enterprise organization, the credential is a Compliance Access Key, which begins with `sk-ant-api01-...` and is created in claude.ai. A scope is a permission granted on that key, and the Compliance API uses two for chats, files, and projects:

- `read:compliance_user_data` covers retrieval.
- `delete:compliance_user_data` is also required for the delete endpoints, and for nothing else.

Because the offboarding service both reads and deletes, its key needs both scopes. A sibling job that only archives content can run on `read:compliance_user_data` alone. Neither scope is granted on any other kind of key, so provisioning the Compliance Access Key comes first.